**Both servers call it `search`, and I can't edit either**

*I'm wrapping our wiki's MCP server and our code index's MCP server. Each has `search`, and other teams own them. Must I ask for a rename?*

No server change is needed. Claude Managed Agents (beta) requires custom tool names to be unique within an agent, so resolve the clash on your side. Define the wrapper yourself under a prefixed name, and have it call the server's original tool name:

```json
{
  "type": "custom",
  "name": "wiki_search",
  "description": "Search the internal wiki.",
  "input_schema": {
    "type": "object",
    "properties": { "query": { "type": "string" } },
    "required": ["query"]
  }
}
```

Your self-hosted sandbox worker registers `wiki_search`, and the implementation invokes `search` on the wiki server. Avoid `mcp__` and `ant__` as prefixes, since both are reserved.